**I reused a rubric that demands a CSV for a task whose description asks for an .xlsx workbook. What will Claude Managed Agents do with that mismatch?**

A description and rubric that contradict each other is the typical case for `result: "failed"`. In Claude Managed Agents (beta), that value on `span.outcome_evaluation_end` means the rubric fundamentally doesn't match the task, and the session goes `idle`. It differs from `needs_revision`, where the agent starts another iteration to close the gaps that the grader found.

The repair belongs in your `user.define_outcome` event: bring `description` and `rubric` into agreement, here by naming the same file format in both. Since `failed` is a terminal result, you can then send a corrected `user.define_outcome` to the same session, which retains its history across chained outcomes.